**Q: Am I right that slow builds were what pushed Mike Krieger to port his tool from Python to TypeScript?**

Yes, the compile step was the impetus, according to Anthropic's July 16, 2026 article on code migrations with Claude Code. The internal tool that Krieger's team works on ships to users as a single binary. Producing it with the Python toolchain took roughly eight minutes per platform, which totaled a 30-minute wait across the build matrix on every release. After the port to TypeScript, the same compile took about two seconds and the binary started 6x faster. The team was also able to retire a separate deployment pipeline.